The Scriptivox plugin in the Claude marketplace lists tools for transcripts and subtitles, along with tools for organizing them. The transcript and subtitle tools include these:

```
get_transcript
edit_transcript
export_transcript
find_in_transcripts
edit_subtitles
```

The organizing tools cover the library, folders, workspaces and tags:

```
open_library
list_folders
move_to_folder
list_workspaces
move_to_workspace
list_tags
```